The customer-inquiry-intake skill in the Claude for Manufacturing plugin tells Claude to give a provisional bid or no-bid recommendation on a customer's request for quotation without waiting for the customer's answers. Claude must name which unanswered question would change that recommendation, and it never asserts a no-bid as a decision. When answers come in later, they re-enter the workflow at the extraction step rather than at scoring. Claude then re-scores the inquiry and says what moved.